Halfway through a refactor of her lab's analysis scripts, a graduate student named Wen has lost track of what Claude Code has changed since her last commit. She would like to watch the edits without leaving the conversation.

She types:

```
/diff
```

The command comes from the built-in `diff` mod, one of the plugins that ship inside Claude Code with their behaviour in a hooks module. It shows the session's uncommitted changes in a pane beside the transcript, file by file, each with its hunks, the blocks of changed lines. The pane is refreshed as Claude edits files and runs commands, so Wen can leave it open while the work continues. The mod's own test also covers a folder outside a git repository: there `/diff` says so and opens nothing.